**We've run static analysis and dependency scanning for years. Now that we have the Claude Security plugin in Claude Code, I figure we can retire them. Any objection?**

Keep them. The Claude Security plugin doesn't replace existing source-code security tools, and it should run alongside static analysis, dependency scanning, and code review. The approaches differ: those tools provide deterministic checks, while the plugin reasons about your code the way a human security researcher would. Its multi-agent scan complements those checks, and your CI scanners continue to handle language-specific rules, supply-chain checks, and policy enforcement.